**`skills` preloads, it does not restrict**

In a Claude Code subagent's frontmatter, `skills` determines which skills are loaded into context at startup. It is not an access list. A subagent with no `skills` field can still use the Skill tool during execution to discover and invoke project, user and plugin skills. Blocking skill use altogether is done through tools: leave `Skill` out of the `tools` list, or put it in `disallowedTools`. This `tools` list, for example, omits it:

```yaml
tools: Read, Bash
```